A grant-review platform fans applications out to many agents. Its developer wants to look inside one reviewer's work, answer the tool calls it makes, and halt everything if the wrong batch was uploaded.

In Claude Managed Agents (beta), that fan-out is a workflow run: a program written by the agent and executed by the server. Every agent in the run works in its own session thread, and the server creates each thread as the workflow needs it.

These threads can be listed, read, and streamed like any child thread, so existing child-thread code can inspect a single reviewer. Their tool calls can be answered from the primary stream, which is the session's event stream. Stopping works at the run level: to halt the threads, the developer asks the agent to stop the run.